A robotics lab's developer inherits a calibration plugin that an administrator froze on one version in claude.ai. She is adding a release pipeline and wants researchers to stay on a known build while new ones are checked. Does the existing freeze make a setup step unnecessary?

No. The Claude Enterprise Plugins API calls the freeze a pin, and the pipeline should set it itself, even for a version that is already served:

```
POST /v1/organizations/plugins/{plugin_id}
{"served_version_id": "<the version to keep serving>"}
```

The request needs `write:plugins`. It sets the pin through the API however it was set before, and she should keep that version's ID. From then on, each upload is stored without being served.

The commitment is lasting. A plugin cannot be unpinned, so every later build meant for members has to be promoted with the same request.